While tidying a teammate's pull request, Tomás notices that a request generating PDF invoices for a bike shop declares a tool nobody on the team wrote. It looks like leftover clutter, and he considers deleting the line.

He should keep it. The request uses Claude Skills, packages of instructions, code and resources that Claude loads for a task, and Claude builds the file by running code. The Claude Cookbook Skills tutorial of October 14, 2025 states that any Claude API request using Skills must include the code execution tool in `tools`. In the Anthropic Python SDK's beta API it looks like this:

```python
response = client.beta.messages.create(
    model="claude-sonnet-4-6",
    max_tokens=4096,
    container={"skills": [{"type": "anthropic", "skill_id": "pdf", "version": "latest"}]},
    tools=[{"type": "code_execution_20250825", "name": "code_execution"}],
    messages=[{"role": "user", "content": "Create a PDF invoice for a bike repair"}],
    betas=["code-execution-2025-08-25", "files-api-2025-04-14", "skills-2025-10-02"],
)
```

The `code-execution-2025-08-25` beta enables that tool.